**Q: What does `jti_reused` mean in the Claude Console's authentication history? The token hadn't expired, so I figured I could keep presenting it.**

An unexpired token is not necessarily reusable. In Workload Identity Federation (WIF), the assertion is the JWT from your identity provider that you exchange for an Anthropic access token. An assertion that carries a `jti` claim can be exchanged only once, and `jti_reused` marks a second attempt with the same JWT. Two patterns commonly produce it: a retry loop that resends the JWT it already submitted, and a refresh that rereads a token that has not rotated yet. The caller sees only `401` with `Authentication failed`. Mint a fresh assertion for every exchange, including retries and refreshes.